To hear customers in their own words, a product team synthesizing feedback in Claude Cowork can give Claude access to support tickets and the tags on them. That access comes from setting up Zendesk as a custom connector. Connecting Google Drive is also possible but not required for the workflow. Every tool Claude is meant to use gets its own connector, and permissions and access stay in the user's hands.